Splitting `speed: "fast"` traffic between Claude Opus 5.5 and Claude Opus 5.6 doesn't give an organization two allowances on a platform that offers fast mode for both models. Requests to either model draw on the same pool, and exceeding it returns a 429 error with a `retry-after` header. That pool is the one fast mode rate limit that these two models have in common.